To tell the API what a compaction summary should preserve, such as page URLs an agent has collected, pass a config with `"type": "summarize"` and an `"instructions"` string. In the Anthropic Python SDK tool runner, with the `compact-2026-09-04` beta, that config has the shape used by the `compaction` param of `messages.create()` and goes to `runner.compact_before_next_turn()`. If you change your mind while the compaction is still pending, call the method again: the later call takes the place of the earlier one.

```py
runner.compact_before_next_turn(
    {"type": "summarize", "instructions": "Keep the page URLs found so far."}
)
```